Claude Desktop's built-in SSH client is the alternative to the OpenSSH client for SSH remote sessions from Windows devices. While the client-selection setting `sshTransport` is unset or `auto`, a host that the device has reached only through the built-in client stays on it, unless the cause was temporary. Regardless of the `sshTransport` value, a device that has neither a usable OpenSSH client nor an `sshClientPath` setting makes every connection with the built-in client.